# Runbook: refreshing MCP credentials during a long message thread

**Applies to:** agents calling the Claude Messages API with message threads (beta, header `message-threads-2026-08-12` on every request) and remote servers listed in `mcp_servers`. A message thread keeps the conversation on the server briefly. The first request carries `"thread": {"type": "create"}`, and each later continue request sends only new messages.

**Situation:** a server's authorization token is about to lapse while the agent is mid-conversation.

1. Obtain the new token and put it into that server's entry in `mcp_servers`. The token is the one part of `mcp_servers` that may differ between requests, so the swap does not trigger `thread_fingerprint_mismatch`.
2. Leave everything else in `mcp_servers` exactly as it was on the create request. The rest of the field is fixed for the life of the thread.
3. Send `mcp_servers` on this continue request and on every other request that uses it. The API stores neither MCP server URLs nor tokens. It does not store the container `id` either, so `container` travels on each request that uses it too.
4. Adjust per-turn settings if you need to. `max_tokens`, `stop_sequences`, `stream`, `metadata` and `service_tier` may take new values on any turn, as may other fields that are neither create-only nor fixed. `fallbacks` is an edge case with its own rules.

**If a 400 `thread_fingerprint_mismatch` comes back:** read the field names in the error. One of the fixed fields changed: `model`, `tool_choice`, `thinking`, `mcp_servers` apart from tokens, `context_management`, `output_config`, the `skills` in `container`, top-level `cache_control`, or the set of `anthropic-beta` values. Restore the old value if the change was an accident. If it was intended, send the full conversation in a new create request and continue from that response's `id`.